**The Zoho Books plugin for Claude: an overview**

Zoho Books appears in the Claude marketplace at claude.com/marketplace/plugins/zohobooks under the tagline "Accounting tasks made simple with Claude". The listing describes a connection between a user's Zoho Books account and Claude that serves two purposes: getting answers out of accounting data, and handling everyday tasks by describing them in chat. The user does not have to search through lists or open records one at a time in Zoho Books to do either.

The question-answering side covers five kinds of records: invoices, customer payments, expenses, quotes, and orders. A user can ask about any of them for any period, and can set the figures from one period against those from another.

Reporting works the same way. Four reports are named in the listing: Profit and Loss, Balance Sheet, Cash Flow, and Aging. Each can be requested for whatever period the user chooses, and each can be compared across periods.

The plugin lists four tools, all carrying the prefix `ZohoMCP_`:

- `ZohoMCP_executeTool`
- `ZohoMCP_getFeatures`
- `ZohoMCP_getSchema`
- `ZohoMCP_listTools`

These four names are the whole tool list on the marketplace page. There is no separately listed tool per report or per record type, even though the features described range across sales, expenses, and receivables.